**I'm new to Claude and keep seeing "preserved thinking." Does every model have it?**

Only select models do. Preserved thinking determines whether a model can use a thinking block, meaning its reasoning from an earlier turn, that your code sends back in the conversation. Nine models have it: Claude Fable 5.2, Claude Mythos 5.2, Claude Fable 5.1, Claude Mythos 5.1, Claude Opus 5.6, Claude Opus 5.5, Claude Sonnet 5.6, Claude Sonnet 5.5, and Claude Haiku 5.5.

Check your platform too, because the set differs. The Claude API covers all nine, Claude Platform on AWS covers seven, and Microsoft Foundry (hosted on Azure) covers four: Claude Opus 5.5, Claude Sonnet 5.6, Claude Sonnet 5.5, and Claude Haiku 5.5.